**Q: I'm new to this. I assumed I'd have to guess what thinking costs me on the Messages API and pick a budget by feel. Is there really no way to measure it?**

You can measure it. Messages API responses include `usage.output_tokens_details.thinking_tokens`, a field that says how many of your billed output tokens were thinking tokens. According to Anthropic's changelog, this lets you see what thinking costs on real traffic and tune your budget from that. So you can read the field on the responses your application actually receives and base your budget on those counts. If you stream responses, take the value from the final `message_delta` event, because the breakdown arrives only there.